`webhook-demo/` is the directory in the claude-quickstarts self-hosted sandboxes examples for Claude Managed Agents that holds the agent and environment shared by the five webhook-started providers. In this version of the examples, the agent and the environment are both files, and they are created with this command:

```
ant apply
```

The five providers started by webhook therefore use a single agent-and-environment pair rather than one pair each.